Planning, voting and meetings in the Model Context Protocol (MCP) project each have a shared service. Planning is at https://plan.modelcontextprotocol.io, voting is at https://voting.modelcontextprotocol.io, and meetings are at https://meet.modelcontextprotocol.io. Improving these services, in cooperation with their current owners, is an in-scope task of the MCP Infrastructure Working Group.